A custody specialist has a wallet's 0x address in hand and wants to adjust its configuration in TRES Finance, but the settings mutation asks for a number rather than an address.

The missing step is a lookup. The tres-settings-management skill in the TRES Finance plugin for Claude Code resolves a wallet address to an internal account ID with the `internalAccount` query of the TRES MCP GraphQL API:

```graphql
query {
  internalAccount(identifier: "0x1887fa9edadeab7562b01cc3f4fa246ace2c3cdd") {
    results {
      id
      name
      identifier
      parentPlatform
    }
  }
}
```

The address goes in as `identifier`, and the results include `id`, `name`, `identifier` and `parentPlatform`. The returned `id` is the number he needed: it is passed as `internalAccountId` in platform settings mutations such as `setPlatformSettings`.